Monitoring participant safety in one particular study can be the primary job of a small expert group with two or more members who are independent of the protocol. The group weighs the study's own data together with relevant background on the disease, the intervention and the target population, and it should generally include independent investigators and biostatisticians. FDA-Clinical-Protocol-Template.md in Anthropic's anthropics/healthcare repository calls this body a Safety Monitoring Committee (SMC).